The operations lead at a design studio connected her AI assistant to the team's workspace, yet she corrects its work every day because it follows a generic process instead of the studio's own.

Anthropic's December 2025 article on skills and MCP servers describes the missing piece. Model Context Protocol (MCP) connects Claude to third-party tools, and skills teach Claude how to use those tools well. According to Anthropic, combining the two makes it possible to build agents that follow a team's workflows, "not generic processes that require constant correction."

Anthropic's example is Notion. An MCP connection lets Claude search the workspace. Adding a meeting prep skill tells Claude which pages to pull from, how to format the prep document and what the team's standards are for delivering meeting notes. The studio already has the connection, so its next step is to write a skill that describes its process.